**Where a change to the memory setting is recorded**

An organization turning its memory setting on or off produces an update whose type name does not contain the word "memory". In the results of the Compliance API call `GET /v1/compliance/activities`, look for a `claude_organization_settings_updated` activity and scan its `updates` array. The relevant entry carries boolean or null values in `current_value` and `previous_value`, showing the state after and before the change, and its `type` is `enabled_saffron`.